**Self-check quiz: Claude token counting with tools**

Token counting (`messages/count_tokens`) returns a request's input-token total before the request reaches Claude. The questions refer to this Python SDK call:

```python
import anthropic

client = anthropic.Anthropic()
response = client.messages.count_tokens(
    model="claude-opus-5-6",
    tools=[{
        "name": "get_weather",
        "description": "Get the current weather in a given location",
        "input_schema": {
            "type": "object",
            "properties": {"location": {
                "type": "string",
                "description": "The city and state, e.g. San Francisco, CA",
            }},
            "required": ["location"],
        },
    }],
    messages=[{"role": "user", "content": "What's the weather like in San Francisco?"}],
)
```

**1. What does `response.json()` show?**
`{ "input_tokens": 403 }` in Anthropic's example. The `get_weather` definition is a client tool, and passing it in `tools` makes it part of the total.

**2. Which tools may be added without causing an error?**
More client tools, or the advisor tool. Every other server tool makes the count fail.

**3. With the advisor tool present, does the number cover the whole exchange?**
No. It accounts only for the executor's first sampling call.

**4. Is every counted token billable?**
Not necessarily. Anthropic may automatically add tokens for system optimizations, and these can appear in the count, but billing covers only the developer's content.

**5. Where is the feature available, and at what maturity?**
It is stable on the Claude API, Amazon Bedrock, Amazon Bedrock (bedrock-runtime), Claude Platform on AWS, both the Anthropic-managed and Google-managed Claude Models on Google Cloud, and Microsoft Foundry. On bedrock-runtime, access goes through Amazon Bedrock's `CountTokens` API.

**6. Does it qualify for zero data retention (ZDR)?**
Yes, it is eligible, with restrictions that apply to Covered Models.